**Keeping a built-in tool out of plugin evaluations**

Nadia evaluates her Claude Code plugin, which drafts database migrations. In some runs Claude hands the work to another agent, and she wants those runs to show what happens without that route. She had been adding "please don't delegate" to the text of each case.

Claude Code 2.1.299 (October 14, 2026) added two controls to `claude plugin eval` that keep specific built-in tools, such as Agent, out of eval runs:

- `--disallow-tools`, a flag on the `claude plugin eval` command
- `disallowed_tools`, a field on an eval case

Nadia can name Agent with `--disallow-tools` when she launches the command, or list it in the `disallowed_tools` field of the cases that should run without it. Either way the tool is kept out of the run, so she can drop the request from her case text.